# Category Placeholders in the Data Analyst Plugin

The Data Analyst plugin, kept in the `data` folder of Anthropic's knowledge-work-plugins repository on GitHub, is designed primarily for Cowork, Anthropic's agentic desktop application, and it also works in Claude Code. Its `CONNECTORS.md` file explains how the plugin refers to the outside tools that a user connects.

Plugin files write a placeholder of the form `~~category`: two tildes followed by the name of a kind of tool. The placeholder stands for whatever tool the user has connected in that category. As an example, `~~data warehouse` might mean Snowflake, BigQuery, or any other warehouse with an MCP server, the server through which a tool is connected.

`CONNECTORS.md` calls plugins **tool-agnostic**. A workflow is described in terms of categories, such as data warehouse, notebook and product analytics, and not in terms of specific products. Particular products do appear in the plugin's `.mcp.json` file, which pre-configures specific MCP servers. Those servers are not the only ones that can be used, because any MCP server in the same category works.

Four categories are defined for this plugin, and each has a placeholder of its own:

- Data warehouse is written `~~data warehouse`.
- Notebook is written `~~notebook`.
- Product analytics is written `~~product analytics`.
- Project tracker is written `~~project tracker`.

The notebook category shows how the included servers relate to the alternatives. Hex is the one notebook server included with the plugin, while Jupyter, Deepnote and Observable are listed as other options. For a user who connects Hex, `~~notebook` refers to Hex. For a user who connects an MCP server for Deepnote instead, the same placeholder refers to Deepnote.